`thinking: {"type": "adaptive"}` brings interleaved thinking with it on the Claude API. Interleaved thinking means Claude can think between tool calls and reason about each tool result before its next step, and in adaptive mode this is automatic. The `interleaved-thinking-2025-05-14` beta header serves manual extended thinking instead. Some models use adaptive thinking at all times, including Claude Opus 5.6 and Claude Fable 5.2. Others, such as Claude Opus 4.8 and Claude Opus 4.7, have thinking off by default and need the `thinking` parameter set first.